**Message threads and caller identity**

A message thread (beta, Claude Messages API) is a server-held conversation that is continued under the identity that created it. A continue request from a different organization, workspace, user or service account returns a 404 with the error code `thread_not_found`. Use the same API key and workspace for the whole thread. On Claude Platform on AWS, use the same IAM role or user throughout.